**We need to downgrade our Claude apps gateway below v2.1.314. I'll just delete the `groups` lines from the upstreams, yes?**

Don't stop there. An upstream's `groups` list is what limits it to certain identity provider groups, so deleting only that key leaves the upstream open to every developer. Before rolling back to a version earlier than v2.1.314, remove from `gateway.yaml` each upstream that has a `groups` list, in full. Then remove every `upstream_model` key and every pricing override that names one of those upstreams. A leftover key or override pointing at a removed upstream keeps the gateway from starting, with the error `references unknown upstream`. At least one upstream has to remain in the file.